Which SDK release can be trusted to skip a denied custom tool call in Claude Managed Agents (beta)? The answer depends on the language, and it applies equally to tool runners and to environment workers, both of which handle the `allow`, `ask` and `deny` outcomes from that release onward. Your own code still has to send the confirmation whenever a call evaluates to `ask`. For Go the threshold is SDK 2.17.0, for TypeScript it is SDK 1.16.0, and for Python it is SDK 2.16.0.